**Ever since an admin required pull requests for our default branch, `ant apply` either makes copies of new agents or refuses to run. Connected?**

Very likely. After each CI apply, the `ant` CLI's lockfile, `claude-lock.json`, has to land on the default branch. GitHub rules that block direct pushes stop that commit. The following run then creates the new Claude API resources again, scheduled deployments included, or refuses to apply if the earlier run also updated a resource.

Two changes let the workflow push:

1. Add a GitHub App to the bypass list of the ruleset.
2. In the workflow's `actions/checkout` step, set `token` to that app's installation token.